"Can't move this design system" sometimes appears with no explanation on the move check card in standalone Claude Design (claude.ai/design). When that happens, click "Download design system" to keep a copy of its files. "Check again" can be tried later, and if the design system still can't move to Claude, contact support about it.